After moving a refactoring agent from Claude Fable 5.1 to Claude Fable 5.2 at `xhigh` effort, a developer sees it launching helper agents to check code it just wrote. A colleague's small script on the same model almost never launches any.

Both observations are consistent with Anthropic's testing. Claude Fable 5.2's use of subagents, the helper agents it starts through a tool, depends on the tasks and on the harness around the model. On short tasks with a minimal subagent tool, it rarely started one. In an agentic coding product whose prompts invite delegation, it delegated readily. At higher effort levels such as `xhigh` and `max` in an agentic coding product, Claude Fable 5.2 used subagents to review its own work, which Claude Fable 5.1 didn't do on the same tasks. The developer should look at effort level and at prompts inviting delegation.